Which credential authenticates a Claude API call made from a GitHub Actions job that uses federation? It is a short-lived Anthropic access token. The job gets it through an exchange: the workflow run first asks GitHub's hosted issuer at `https://token.actions.githubusercontent.com` for a signed JWT (JSON Web Token) describing the run, then trades that identity token for the Anthropic one. So two different tokens are in play, one from GitHub and one from Anthropic. This mechanism is named Workload Identity Federation, or WIF.